**Trailing results in an async tool loop's history**

Trailing results are tool results that end the `messages` list with no response from Claude stored after them. An async tool loop on the Messages API produces them in two ways. An empty response is left out of the history, and the loop carries on. Alternatively, the loop stops before storing a response, either after an error or after a response that stopped early, such as at `max_tokens`. The running calls are then ended. Results added in either situation go into that trailing `user` message.